The demand-intake skill in Anthropic's claude-for-legal litigation-legal plugin asks whether a demand letter needs a marking, that is, a "without prejudice" or "without prejudice save as to costs" label. According to the skill, settlement communications do need one, while assertions of claim often don't. It notes that jurisdiction matters and says to ask if unsure.